Planning work such as research briefs, article outlines and editorial calendars; drafting work such as original blog drafts, tutorials, product and landing copy and case studies; and later-stage work such as evidence checks, substantive editing, SEO rewrites, repurposing, accessibility, localization and content updates all fall within one Claude marketplace plugin. Its 16 Agent Skills are published together as Content Writer Skills - Automations.app.